Support requests keep landing on Mei's desk from people whose installed plugin is too old for the command they are running. She wants the command to stop early and say what to do.

The version-checking template in the marketplace guide of the plugin-dev plugin's command-development skill handles this case for Claude Code slash commands. It detects the plugin version from plugin.json and compares it with the required minimum, which is 2.0.0 in the example. When the installed version is lower, the command reports an error showing both the required and current versions, gives the update instruction, and exits:

```markdown
❌ ERROR: Incompatible plugin version

This command requires plugin version >= 2.0.0
Current version: $PLUGIN_VERSION

Update plugin:
  /plugin update plugin-name

Exit.
```

If the version is high enough, the template prints "✓ Version compatible" and the command continues. Mei's users would see the mismatch along with the exact line to run.